Twice the expected number of requests from C# streaming code points to a stream that is being read twice. In the Claude API C# SDK, a second pass does not reuse the first request; it sends a new one. This happens, for example, when a loop handles events and the code afterward asks `.Aggregate()` for the final `Message`. The fix is a single pass over `client.Messages.CreateStreaming(parameters)` that collects while it reads:

```csharp
var aggregator = new MessageContentAggregator();
await foreach (RawMessageStreamEvent streamEvent in client.Messages.CreateStreaming(parameters).CollectAsync(aggregator))
{
    // handle the event
}
Message message = aggregator.Message();
```